**Q: Our credentials cover more than one workspace. How do I name a workspace on a request from PHP?**

Pass the `workspace_id` request option. Version 0.47.0 of the Anthropic PHP SDK (2026-09-04) added it for multi-workspace credentials, so you need that version or a later one.

The release contained two other changes that administrators may care about. It added Claude Tag category and user breakdowns to usage reports. It also raised the limit on Managed Agents vault refresh tokens to 8192 characters. Keep the request option distinct from the `workspace_id` parameter on the user profiles methods, which came separately in version 0.49.0 (2026-09-15).